The "Encouraged" list in Claude Academy's example nonprofit AI use policy covers everyday work done in the organization's Claude account. Among its items are donor and supporter information (names, contact details, giving history), program and client data in aggregate or with identifiers removed, and internal operations such as budgets and spreadsheets, process documentation, planning and translating materials. Two standing rules apply to all of it. A person reviews anything before it goes outside the organization, and staff leave out names and identifiers when the task doesn't need them.